`next_page_token` is the recommended way to paginate results in the Zoom REST API, meaning to retrieve a long result set one page at a time. The alternative, `page_number`, is legacy and is being phased out. Both points are stated by the Zoom plugin's `build-zoom-rest-api-app` skill in the `anthropics/knowledge-work-plugins` repository, which refers readers to `troubleshooting/common-issues.md` for pagination pitfalls.